"We use Opus" is all a patent-search startup's budget note says, and a new engineer has to turn it into a number for the claim-summarizing service. One figure will not do, because Claude Opus models fall into three price groups.

Base input / output rates per million tokens (MTok), in USD:

| Models | Input | Output |
| --- | --- | --- |
| Claude Opus 5.6, Opus 5.5 | $4 | $20 |
| Claude Opus 5, 4.8, 4.7, 4.6, 4.5 | $5 | $25 |
| Claude Opus 4.1, Opus 4 | $15 | $75 |

The last two are retired, with exceptions: Claude Opus 4.1 remains on Claude Models on Google Cloud (Google managed) and Bedrock, and Claude Opus 4 remains on Claude Models on Google Cloud (Google managed). The engineer finds that the service calls Claude Opus 4.8 and budgets $5 for input and $25 for output per MTok.